On a film shoot, a production-coordination agent built on the Claude API runs from dawn to wrap, juggling call sheets, crew contacts, equipment and locations. Its developer has already cached the tool definitions and believes that choice rules out other ways of managing context.

It doesn't. Claude Platform's four approaches (tool search, programmatic tool calling, prompt caching and context editing) can be used together, because each solves a different part of the problem.

A long-running agent like this one might run three at once. Tool search loads fewer tool definitions, by marking tools `defer_loading: true` and adding a tool search tool. Prompt caching amortizes the cost of the remaining definitions. Context editing trims stale `tool_result` blocks as the day's conversation grows. If repetitive chains of small calls show up, programmatic tool calling is worth considering too, running them as one script in Anthropic's code execution sandbox.